`countersignatory_place_order` creates an order on Countersignatory, the Claude marketplace plugin through which agents buy a human's approval, verification or judgment. The order is unpaid when created. The tool returns two ways to pay for it: an x402 payment request, in USDC on Base, for an agent with a wallet, and a card checkout link for a person.